`/docs`, `/redoc` and `/openapi.json` are FastAPI's interactive documentation and OpenAPI routes. In the Claude Tag Custom Gateway sample (GitHub repository anthropics/claude-tag-wif-gateway-sample), a reference gateway that validates Claude Tag identity tokens and proxies requests to downstream services, all three are turned off. The stated reason is that the gateway should not publish its route list.